**Real-time text during dictation in Claude for M365**

Dictation in Claude for M365 displays its transcription in real time. While the user talks, the words appear in the composer, the area of the chat input that holds the prompt. The user does not have to stop the microphone before seeing any text. This applies wherever dictation is supported: the desktop versions of Excel, PowerPoint, Word, and Outlook, in organizations using direct Claude authentication.